Two tickets reach Farah's help desk, both from Windows users of Claude Desktop on third-party (3P). One person's interactive page still shows no webcam picture. Another got a camera prompt from Windows while only picking a microphone to dictate a message. Both came after IT set `artifactsDeviceAccessEnabled` to `true`, the key (version 20.3155.0 or later) that lets live artifacts, the interactive pages Claude saves on the device, use the camera and microphone.

For the first ticket: on Windows the camera works from the next start of Claude Desktop after the app has received the key, so Farah suggests a restart. It doesn't work on Windows if **Keep only your organization ID and restrictions on disk** is on in the Enterprise Admin Console.

The second follows from the key being on: Windows can ask to let Claude use the camera even when the user only chooses a microphone.